"My checklist from last quarter's rollout had two more screens than this," says a systems administrator at a federal department. He is configuring Claude for Government for three bureaus, each set up as its own active organization, and he cannot find where to set spending limits or allowed apps for their staff. Nothing is broken. When a Claude for Government tenant has more than one active organization, the **Seat tiers** and **Products** steps belong to each organization's owner, who completes them in their own organization setup wizard. The tenant setup wizard includes those steps when the tenant has one active organization. His move is to ask the three bureau owners to open their organization setup wizards, where seat tiers set each person's spend limits and the optional **Products** step sets which Claude products members can sign in to.